**So the spreadsheet skill in the KYC Screener plugin needs Excel open to fill in a workbook, I take it?**

No, it is built for the opposite case. The xlsx-author skill, one of the skills included in the KYC Screener plugin on the Claude marketplace, produces a .xlsx file on disk instead of driving a live Excel workbook. The listing calls this headless, meaning that the file gets written without a running Excel window. Its stated purpose is managed-agent sessions with no open Office app. The result of using xlsx-author is a saved spreadsheet file, not edits to a workbook that someone has open.